Two teams at a game studio each manage their own Anthropic access rules in code, and both want to label a rule after their deploy job. Luis, who leads the second team, has typed "Prod Deploy Pipeline" and is unsure whether it will be accepted.

That label goes in the `name` argument of `anthropic_federation_rule`, the resource in the public beta Anthropic Terraform provider that binds an external OIDC identity to Anthropic. The name is a slug identifier, limited to lowercase letters, digits and hyphens, so capitals and spaces are out:

```terraform
name = "prod-deploy-pipeline"
```

The name must also be unique within the whole organization. If the first team already holds `prod-deploy-pipeline`, Luis's duplicate returns 409. A different slug, such as `prod-deploy-pipeline-2`, fits the format and avoids the clash.